**Why a long summary ends in "_(truncated)_"**

Slack's text limit is roughly 4,000 characters, so the Claude Cookbook's Slack data analyst bot keeps the first 3,900 characters of a longer summary and adds the marker "_(truncated)_" on a new line. The length check applies after a formatting step. The Markdown written by the agent in the Claude Managed Agents session is first converted for Slack, and the Python bot does that with `SlackMarkdownConverter().convert()` from `markdown-to-mrkdwn`.

```python
text = SlackMarkdownConverter().convert(summary)
if len(text) > 3900:  # Slack text limit ~4000 chars
    text = text[:3900] + "\n_(truncated)_"
```